Permission requests in Claude for iOS are contextual: they appear when a feature that requires permission, such as location or calendar access, is needed, and they include a clear explanation of why Claude wants the access. The user responds to the prompt by choosing one of three options: Allow once, Always allow, or Don't allow. Health data is an exception, since it uses the standard iOS Health permissions screen.